Logs from a chess training app show a helper agent that still has its web tool but never gets a page back. Each call ends in a `url_not_allowed` error, and the text includes `no domain is permitted`.

The app runs a multiagent session on Claude Managed Agents (beta, header `managed-agents-2026-04-01`). The session's agent allows `example.com`, while the openings helper, listed in the `predefined_agents` list of `subagents`, allows only `example.org`. A host must be covered by every applicable `allowed_domains` list, and these two have no domain in common. In that state the tool is not removed. It stays available to the agent, every call fails with that error, and the tool description tells the model the same thing.

The remedy is to keep each listed agent's `allowed_domains` inside the session agent's. Here, the helper could list `openings.example.com`, which `example.com` covers as a subdomain.